**Q: My agent makes six tool calls in a row with no human input. Will one `clear_at` reminder at the start cover all six rounds?**

It will not. For a system message with `"clear_at": "next_user_message"` on the Claude API (beta `mid-conversation-system-clear-at-2026-08-21`), the "next user message" is any message in the user role, including one that holds only `tool_result` blocks. A reminder appended at the start of the loop is therefore cleared as soon as your code sends the next batch of tool results.

When a later round needs the reminder too, append a new turn-scoped message after that round's `tool_result` message and leave the cleared one where it is. On Sonnet 5.5, do not repeat a reminder after every tool result in any form.